A backend developer inherits an application that pulls web data through Tavily. Her company has decided to switch vendors to Parallel, and she is told that the app must act the same afterward. The Parallel plugin for Claude includes a skill for this job, `migrate-to-parallel`. Its description says that it migrates Exa, Tavily, Perplexity or Firecrawl web-data integrations to the appropriate Parallel products. Two details in that description matter to her. The migration is meant to be done "completely," and it is meant to happen "while preserving application behavior," which is the requirement she was given. The description says to use the skill when replacing these providers' SDKs. Since Tavily is one of the four providers named, her project falls within what the skill covers.